**When the old proposal and the specification disagree**

While building a client, Sofia notices that the design document for a Model Context Protocol (MCP) feature describes one behavior and the current specification describes another. She starts preparing an edit to the design document.

The right place for her report depends on the status of that Specification Enhancement Proposal (SEP). Before a SEP is Final, problems with it are raised on the SEP's pull request. Once it is Final, the SEP is a frozen record of the design as it was accepted. Where the specification has diverged since then, the specification governs.

The SEP that Sofia found is Final, so she should build her client to the specification and drop the edit. If she believes that something is wrong, she reports it as an issue against the specification.